**Plugin name prefix in Claude Code**

The plugin name prefix is attached to the skills and agents that a Claude Code plugin provides. A skill named `hello` inside a plugin named `my-plugin` is therefore run like this:

```text
/my-plugin:hello
```

The plugin's name comes first, then a colon, then the skill's name. Thanks to the prefix, two different plugins can each ship a skill called `hello` and the two won't collide.